**Auto mode: tokens, cost and latency**

Auto mode in Claude Code may have a small impact on token consumption, cost, and latency for tool calls, Anthropic said in its March 24, 2026 announcement. Auto mode is the permissions mode in which Claude makes permission decisions on the user's behalf and a classifier reviews each tool call before it runs.